# Code review: a Claude Code settings file for the API team

The pull request adds `packages/api/.claude/settings.json` to a monorepo. Its description reads: "Lets Claude Code work in the shared and web packages and follow their CLAUDE.md files. Set `CLAUDE_CODE_ADDITIONAL_DIRECTORIES_CLAUDE_MD=1` before launching."

```json
{
  "permissions": {
    "additionalDirectories": [
      "../shared",
      "../web"
    ]
  }
}
```

**Structure: correct.** `additionalDirectories` belongs inside `permissions`, and it opens directories outside the working directory to Claude Code. With this file, a session in `packages/api/` can read and edit `packages/shared/` and `packages/web/`.

**Paths: correct for the intended launch point.** Relative entries are resolved from the directory where Claude is started. Launching in `packages/api/` makes `../shared` and `../web` point to the two sibling packages.

**File choice: correct if the whole team needs both siblings.** The committed `.claude/settings.json` is meant for directories that everyone in the area needs. If `../web` is only the author's preference, it belongs in `.claude/settings.local.json`, or the author can pass `--add-dir` at launch for one-off access.

**Description: please fix.** Directories in `additionalDirectories` do not load their CLAUDE.md or `.claude/rules/` files, and the environment variable does nothing for them. The variable works on directories added with the `--add-dir` flag or the `/add-dir` command, so the launch instruction should be:

```bash
CLAUDE_CODE_ADDITIONAL_DIRECTORIES_CLAUDE_MD=1 claude --add-dir ../shared
```

**Skills: worth a note.** This committed file will not load the siblings' skills either. Through the setting, they load only from `.claude/settings.local.json` in Claude Code v2.1.349 or later.